**Is there a talk coming up about how Shopify handled Black Friday with AI agents? When is it, and who's speaking?**

Yes. The webinar is called "Engineers, agents, and Black Friday: what Shopify learned at peak," and claude.com lists it for December 3, 2026, from 11:20 to 11:50 AM PT, a half-hour slot. The featured speaker is Farhan Thawar, Shopify's VP and Head of Engineering. In the talk he shares what the Black Friday weekend showed about three things at Shopify: its systems, its people and its agents. The session belongs to the Guest Lecture Series on Engineering Leadership.